**`option_not_applied`**

`option_not_applied` is the prefix of one rejection message from the `claimed` promise on `SpareProcess`, the alpha handle that `prewarm()` returns in TypeScript Agent SDK v0.3.282 or later. It means the session is running, but without the `model` or `maxThinkingTokens` you passed to `claim()`. Any other rejection means your prompt hasn't run, so start the session with `query()` instead.

```typescript
try {
  await spare.claimed;
} catch (err) {
  if (err instanceof Error && err.message.startsWith("option_not_applied")) {
    // Session is running without the requested model or maxThinkingTokens
  } else {
    // Prompt hasn't run: start the session with query()
  }
}
```